The HealthEx connector links Claude to a person's own health records. It securely pulls data from all of that person's care providers into one place, which lets Claude summarize their health, explain lab results, help prepare questions for the next doctor's visit, and guide daily routines such as exercise. A user might ask, "Show me a summary of my health records." The integration depends on Claude's ability to use remote connectors. It is available to Claude Pro, Max, and Ultra users in the United States, and it supports understanding rather than medical advice, diagnosis, or treatment recommendations.